The signaling WebSocket is Phase 1 of a Zoom RTMS connection and serves as its control plane. The Zoom plugin's RTMS architecture reference (anthropics/knowledge-work-plugins, partner-built folder) lists five responsibilities for it. It handles authentication by validating the signature and establishing the session. It provides media server discovery, returning the media server URL in the handshake response. It carries start/stop streaming commands and heartbeats that keep the connection alive. It also delivers event notifications, such as participant join/leave and sharing start/stop.